To let a content-calendar agent post drafts to Notion from its own scripts, a freelancer pasted the Notion key into the system prompt. On Claude Managed Agents that is a bad workaround, because prompts and user messages persist in the session's event history.

The key belongs in a vault, the Managed Agents credential store, as an `environment_variable` credential:

```json
{
  "display_name": "Notion API key for sandbox",
  "auth": {
    "type": "environment_variable",
    "secret_name": "NOTION_API_KEY",
    "secret_value": "ntn_your-secret-here",
    "networking": {
      "type": "limited",
      "allowed_hosts": ["api.notion.com"]
    },
    "injection_location": { "header": true, "body": false }
  }
}
```

Everything except `display_name` sits inside `auth`. Add the credential with `client.beta.vaults.credentials.create(...)` and pass the vault in `vault_ids` when creating the session. The sandbox holds only an opaque placeholder, and the real value replaces it as requests leave for `api.notion.com`. Self-hosted sandboxes do not support this credential type.